**Q: Scopes for listing, getting, adding, editing and removing Zoom Rooms?**

The granular OAuth scopes reference in the partner-built Zoom plugin (in Anthropic's knowledge-work-plugins GitHub repository) gives each of these five Zoom API endpoints its own scope, in an `:admin` and a `:master` variant:

| Endpoint | Scope before the suffix |
|---|---|
| List Zoom Rooms | `zoom_rooms:read:list_rooms` |
| Get Zoom Room profile | `zoom_rooms:read:room` |
| Add a Zoom Room | `zoom_rooms:write:room` |
| Update a Zoom Room profile | `zoom_rooms:update:room` |
| Delete a Zoom Room | `zoom_rooms:delete:room` |

Adding a room is therefore listed as `zoom_rooms:write:room:admin` or `zoom_rooms:write:room:master`. Listing is the only one of the five whose resource is `list_rooms`; the other four use `room`.